When an agent on a Claude Managed Agents self-hosted sandbox issues a custom tool call and the result never arrives, the evidence is in the session's state. Read two values from the session: its status and its stop reason. An unreturned custom tool call leaves the status at `idle` and the stop reason at `requires_action`. Managed Agents is a beta feature, used with the `managed-agents-2026-04-01` header.